**Evidence in your own systems: confirming and watching an EFS setup**

Enterprise Frontier Safeguards (EFS), available in beta on Claude Platform, uses a storage bucket that the customer owns and, optionally, an encryption key that the customer manages. Because these resources belong to the organization, it can observe them directly, and they answer two separate questions.

The first question is whether the setup has taken effect. To find out, send the workspace test requests containing no sensitive data, then look in the bucket chosen under **Sealed Safety Data storage**. Sealed Safety Data consists of prompts, responses, and model reasoning, encrypted in Anthropic's format. When the bucket selection is in effect, new objects arrive under `slab/` or `safeguards-data/slab/`. The first of them starts a 10-minute wait, and real traffic follows only after it ends.

This inference has a limit. A bucket that already receives data from another workspace will gain objects anyway, so their arrival says nothing about the change just made. In that situation, ask the Anthropic account team before sending real traffic.

The second question is who reaches the resources over time. The organization's own logs show the callers of its Amazon S3 bucket and of its customer-managed key. For the key, Anthropic's calls show in the audit log once the key takes effect. Their number doesn't track traffic, since the log has no call for each request. The thing to examine is identity: apart from the organization's own team, the only caller should be the identity that the setup page for the key's service names. A different caller, on either the bucket or the key, is a matter for the Anthropic account team.